An MCP tunnel on Claude Platform (research preview) has three layers at which a request can fail, and they should be diagnosed in a fixed order. First comes the outbound connection to the tunnel edge, which the cloudflared component makes. Second is the inner TLS, which runs from Anthropic to your proxy. Third is routing and IP validation toward the upstream MCP server, the server that the proxy forwards requests to.